Lena, a junior developer at a game studio, has finished the lessons on connecting Claude to her team's functions. She has a short gap before a meeting and wonders whether she can check her understanding in that time, and whether she will have something to show her lead afterward.

In the Claude Academy course "Tool use with the Messages API", the last group is "Quiz and next steps". There is one course quiz, labeled Quiz 1 of 1 and listed at 10 minutes. It comes after "Cut the cost of tool-heavy workflows". Next is a lesson called "Start fixing your own tools", and the course ends with a completion badge. Lena can take the quiz at academy.claude.com now, then continue to that lesson and the badge.